Wen leads automation at a game studio. She has seen colleagues use Claude Code, and she wonders whether getting Claude into unattended GitLab jobs means learning a different tool, or whether she can fold it into her own scripted workflows.

Claude Code for GitLab CI/CD, currently in beta, is built on top of the Claude Code CLI and the Agent SDK. That foundation enables programmatic use of Claude, both in CI/CD jobs and in custom automation workflows. In the quick-setup job, the pipeline installs the CLI and then calls the `claude` command with a prompt passed through `-p`:

```bash
curl -fsSL https://claude.ai/install.sh | bash
export PATH="$HOME/.local/bin:$PATH"
claude -p "Task: Review this MR and implement the requested changes"
```

The `export` line is needed on the quick-setup image, `node:24-alpine3.21`, where `~/.local/bin` isn't on PATH.